Imagine giving an agent a tool that sends a payout from your account. On Claude Managed Agents (beta), a human should sign off on each such call, and the same goes for payments, withdrawals and transfers. Server evaluation under `auto` is not a human checkpoint, and `always_allow` involves no approval, so both are ruled out. If your own application implements the tool as a custom tool, it must wait for that person's approval before running the call. The permission policy to set is `always_ask`.